A bioinformatics researcher, Emil, downloads analysis scripts from labs he has never met and wants Claude Code to adapt and run them against public web services. His first idea is to pipe everything in and let it go.

Five practices are recommended for untrusted content in Claude Code, and they reshape his plan:

1. He reads each suggested command before approving it.
2. He avoids piping untrusted content directly to Claude.
3. He verifies proposed changes to critical files.
4. He runs scripts and tool calls in a virtual machine (VM), which matters most when external web services are involved.
5. He reports suspicious behavior with `/feedback`.

Untrusted material can carry prompt injection, meaning malicious text that tries to override the assistant's instructions. Claude Code's built-in protections significantly reduce that risk, but no system is completely immune to all attacks.